**Q: New to this. Our network has a proxy that inspects TLS and signs traffic with our company's own certificate authority. How do I get git on a Claude Code self-hosted runner to accept it?**

Two approaches work for a runner that uses Anthropic-managed git, where clones, fetches and pushes go through Anthropic. The first is to install your CA in the runner host's system certificate store, and git then trusts it with no variable set. The second is to point `GIT_SSL_CAINFO` at a PEM file of your CAs in the runner's environment:

```bash
GIT_SSL_CAINFO=/etc/ssl/corp-ca.pem
```

The runner's handling of that variable requires Claude Code v2.1.283 or later. Avoid `GIT_SSL_NO_VERIFY` as a shortcut, because the runner's own clone checks certificates even when it's set. Self-hosted environments are in public beta on Team and Enterprise plans.